No Claude plan is excluded from having Claude produce downloadable spreadsheets, presentations, Word documents and PDFs. Users on Free, Pro, Max, Ultra, Team and Enterprise all have access, whether they work in a web browser, in Claude Desktop or in Claude Mobile. The feature that every one of these plans includes is code execution and file creation.